The built-in verbs mod in Claude Code was extended to more surfaces in version 2.1.333 (November 30, 2026). It began to also run in `-p`, in the SDK, in Desktop and in the IDE extensions. The release widened the effect of disabling it as well: turning the mod off started to apply to conversations exported from VS Code.